Because Prospector, Common Room's data on people not yet in a workspace, cannot be searched by email or profile URL, a lookup there needs a name and a company. An email supplies the company through its domain, so Claude asks only for the name. A LinkedIn URL, a Twitter/X or GitHub handle, or a bare name leads Claude to ask for name and company. This fallback begins after a failed Contact search, when Claude tells the user "Common Room doesn't have a record for this person." It is laid out in the contact-research skill of the Common Room plugin.